Key-based access is how parsing code should read values from Claude Opus 5.6 when a request uses structured outputs or strict tool use. It means looking a value up by its field name instead of by its position. The reason is that optional fields can arrive in any order. For the input of a strict tool, the freedom is wider, because all of its fields can come in any order.